Mei, a site reliability engineer at a game studio, has been asked to retire a build bot's identity in the studio's Claude organization. She knows that the call needs an administrator-level token, but she doesn't know where such a token comes from.

The call is Archive Service Account in the Claude API's beta organization endpoints (`POST /v1/organizations/service_accounts/{service_account_id}/archive`), where a service account is a named non-human identity in the organization. It requires an OAuth access token with the `org:admin` scope, and there are two sources for one. The first is a login command:

```bash
ant auth login --scope org:admin
```

The second is a workload identity federation (WIF) rule. A token from either source works for Mei as long as it has the `org:admin` scope. An Admin API key is not a third option, since the endpoint does not accept those keys.